**The `anthropic_version` body field**

`anthropic_version`, spelled with an underscore, is the JSON body field that carries the API version in Anthropic's sample Claude token-counting request for Google Cloud (Google managed). That request sends no `anthropic-version` header. The field sits at the top level of the body:

```json
{
  "anthropic_version": "2026-10-21",
  "model": "claude-opus-5-5",
  "messages": [{"content": "Hello, world", "role": "user"}]
}
```

The sample requests for Google Cloud (Anthropic managed) and Microsoft Foundry differ: they state the version in the hyphenated header `anthropic-version: 2026-10-21`.